**The Claude Opus 5.6 migration checklists stop at Opus 4.1 and Sonnet 5. Mine are older than that. Now what?**

The answer depends on the model family.

For an Opus model released before Claude Opus 4.1, treat Claude Opus 4.1 as your starting point and use its changes and checklist. Expect, among other things, that Claude Opus 5.6 keeps thinking always on and rejects thinking budgets, sampling parameters, and prefill.

A Sonnet model older than Claude Sonnet 5 takes two stages. Follow the Claude Sonnet migration guide first, and only then move on to Claude Opus 5.6.

Both paths apply to Messages API code. Claude Managed Agents has its own steps for moving an agent to a new model.